**Can someone explain "sticky routing" for message threads? What sets it off, and who does it apply to?**

Sticky routing belongs to server-side fallback on the Claude API. It starts when a create request or a request without `thread` falls back. A continue request on a message thread (beta) never starts it and never uses it.

For about an hour afterward, later create requests for the same conversation that include `fallbacks` might go directly to the fallback model, without trying the model you requested. The API stores none of those turns, and each one that is answered restarts the hour.

Sticky routing doesn't apply to an organization or workspace that uses zero data retention or customer-managed encryption keys.